A log-analysis product lets Claude dig through large server logs. Two failures puzzle the developer: one appears when Claude prints an entire log, and another when Claude tries to open a path that was mistyped. Both come from the Claude API's code execution tool, which runs Claude's work in a sandboxed container and reports problems through an `error_code` in the tool result.

These two codes each belong to a single sub-tool. The shell sub-tool, `bash_code_execution`, can return `output_file_too_large` when command output exceeds the maximum size, which explains the full log dump. The file sub-tool, `text_editor_code_execution`, can return `file_not_found` when a file doesn't exist for a view or edit operation, which explains the mistyped path.

The developer handles `output_file_too_large` on Bash results and `file_not_found` on text editor results. Prompting Claude to filter logs before printing, for example with the pre-installed `rg` (ripgrep), keeps output smaller.